**Q: I assumed archiving a federation issuer only hides it from listings, and that rules pointing at it keep working. Is that how it behaves?**

No, archiving affects the rules too. In the `anthropic_federation_issuers` data source of the Anthropic Terraform provider, each issuer has a read-only string attribute named `archived_at`. If that attribute is set, all rules referencing the issuer reject token exchange.

You are right that archived issuers drop out of the default listing, because the data source's `include_archived` argument defaults to false. To inspect `archived_at` on archived issuers, set the argument to true:

```hcl
data "anthropic_federation_issuers" "with_archived" {
  include_archived = true
}
```